Once per round, run by one script: that is how often and how the compiler is invoked in the Claude Code Migration Kit's compile step. Agents are denied the compiler while they translate, and its error list is delivered later as a machine queue. The script doing the work is the survey-build script, and the stage in which it runs is Step 4.